Agent SDK Dev, the Claude marketplace plugin for building Claude Agent SDK applications, lets a developer start verification with a plain request to Claude. After development, the developer asks:

```
Verify my Agent SDK application
```

The request runs what the plugin's listing describes as comprehensive checks on the application. The developer then receives a detailed report that includes recommendations.